A buyer for a garden-supplies chain is heading into the busy season. He wants to know when his best-selling hose will run out, how much to reorder, and whether last year's planters are sitting in excess.

All three questions fall under `truegradient-supply-inventory`, a skill in the TrueGradient Planning Analysis plugin listed in the Claude plugin marketplace. It answers supply and inventory questions from TrueGradient inventory-optimization data. Its coverage includes stock on hand, total inventory, days of cover, stockout timing, reorder plans, reorder points and quantities, safety stock and excess.

The hose question is about stockout timing, the order size is a reorder quantity, and the planters come under excess. To ask Claude these things he needs the plugin and the TrueGradient connector it requires, which is published in Claude's connector directory.